**Q: We're happy to let people build artifacts in Claude Desktop, but I'd like a say in what those artifacts can reach, such as connectors or devices. Is that configurable on a third-party deployment?**

It is. Claude Desktop on 3P (third-party deployments) offers four managed-configuration keys that set what artifacts may use. Connectors are governed by `artifactsConnectorsEnabled` ("Allow artifact connectors") and devices by `artifactsDeviceAccessEnabled` ("Allow artifacts to use devices"). The other two are `artifactsClaudeEnabled`, named "Allow Claude in artifacts", and `artifactsEmbeddedVideosEnabled`, named "Allow embedded videos in artifacts". Look for them in the Capabilities category rather than Connectors, even for the connector key. All four also work with the Admin Console.